Research teams sometimes want to move faster on synthesis, recruiting and study planning while staying inside their AI environment. A plugin in the Claude marketplace is designed for teams with that goal. It links Rally to an agentic recruitment workflow, it is built as Rally's MCP server, and its marketplace identifier is rally-mcp.